**What the Ticketmaster app does, according to its Claude marketplace listing**

The Ticketmaster app, as described on its plugin page in the Claude marketplace, is a way to discover upcoming live entertainment. Three kinds of event are named: concerts, sports games and theatrical productions. The listing says the app makes discovering them easy, helps users find events they love, and lets them secure seats "in just a few taps". These descriptions are the listing's own claims about the app.